**Uploading a single-cell analysis skill to a personal Claude.ai setup**

An individual researcher who wants scvi-tools guidance in Claude.ai needs a downloaded ZIP file and the upload option that appears after selecting Add in Claude's skills. Picking the ZIP there is the final step. Missing skills or Add controls point to the "Code execution" setting, or to the team admin on a Team or Enterprise plan. The file being uploaded is the `scvi-tools` skill, the scVI-Tools skill bundle.